Beatriz wrote a set of allow and deny rules for her company's Claude Code rollout. Checking telemetry to confirm they arrived, she finds some entries name a tool while others show nothing but a redaction marker, and she suspects corruption.

This is how Claude Code v2.1.274 or later redacts permission rules in `managed_settings.settings`, the attribute that `OTEL_LOG_MANAGED_SETTINGS=1` adds to the `claude_code.managed_settings_resolved` OpenTelemetry event. A rule in `permissions.allow`, `permissions.deny`, or `permissions.ask` keeps its tool name and loses its content, as in this fragment:

```json
{"permissions":{"deny":["Read([REDACTED])"]}}
```

That form applies when the tool is built into the running version of Claude Code, or when it is an `mcp__` reference such as `mcp__jira__create_issue`. Every other rule is exported as plain `"[REDACTED]"`. Because lists keep their length, Beatriz can still count the rules on each machine.